**Where per-client tracing choices live in the Anthropic C# SDK**

Recording content in traces and switching spans off are both decided per client when C# code calls the Claude API, and both choices go through the same place. To adjust tracing, assign a settings object, such as one that sets `Traces.ContentMode`. To stop a single client from producing OpenTelemetry spans, assign `false` instead:

```csharp
AnthropicClient quietClient = new() { OpenTelemetry = false };
```

The member that takes either form is the `OpenTelemetry` property of `AnthropicClient`.